To get a list of TODO comments plus a count back from a Claude Agent SDK agent as validated JSON, the output schema needs a top-level object that requires an array of items and a number. Every item must carry the comment text, its file and its numeric line, while the author and date strings may be missing. The SDK's Python TODO tracking example writes this shape as `todo_schema`:

```python
todo_schema = {
    "type": "object",
    "properties": {
        "todos": {
            "type": "array",
            "items": {
                "type": "object",
                "properties": {
                    "text": {"type": "string"},
                    "file": {"type": "string"},
                    "line": {"type": "number"},
                    "author": {"type": "string"},
                    "date": {"type": "string"},
                },
                "required": ["text", "file", "line"],
            },
        },
        "total_count": {"type": "number"},
    },
    "required": ["todos", "total_count"],
}
```